The Carta integration for Claude offers a specific set of capabilities to Carta's cap table customers, a cap table being the record of a company's equity ownership. Its listing on the Claude marketplace says these customers can pull cap table ownership, 409A valuations and stakeholder details. They can also model pro-forma rounds, meaning projected financing rounds, and analyze exit scenarios.